Redis 7 ships in Claude Managed Agents (beta) cloud sandboxes as a server plus the `redis-cli` client, and PostgreSQL 16 ships as a server plus the `psql` client. Neither server is running by default in these Anthropic-hosted Linux containers. SQLite is offered differently: it is available through language bindings, for example Python's `sqlite3` module:

```python
import sqlite3
```

This database lineup applies to `cloud` environments rather than self-hosted sandboxes.